A $5 ceiling on a Claude Managed Agents session is written as the amount `"500"`, because the figure counts cents. When the cap is reached, the session pauses in `idle` status. The ceiling can later be adjusted or dropped, but there is no way to add one to a session that started uncapped. The setting is the optional `budget` object passed at session creation:

```ts
const budget = {
  type: "limit",
  max_list_cost: { amount: "500", currency }, // 500 cents = $5
};
```